**Email or user ID: which identifier does a membership call want?**

It depends on whether the person is already in the Anthropic organization. Someone new is addressed by email, with `client.beta.organization.invites.create(email="user@example.com", role="developer")`. A current member is addressed by user ID, whether the goal is a different role, with `client.beta.organization.users.update("user_...", role="developer")`, or removal, with `client.beta.organization.users.remove("user_...")`. These are Claude Admin API methods in Python spelling, and the invite and the update share the `role` keyword.